**Is `max_tokens: 1` still the trick for priming the cache?**

*I've long primed Claude's prompt cache by asking for one token and throwing it away. I assumed one was the lowest value allowed.*

Zero works, and `max_tokens: 0` replaces that older workaround on the Claude API. It improves on it in three ways. There is no single-token reply to discard, because the response comes back with `content: []`. No output tokens are billed, although the normal cache-write charge on `cache_creation_input_tokens` applies. The purpose of the request is also unambiguous.

When you switch, note that `max_tokens: 0` is rejected with `stream: true`, `thinking.type: "enabled"`, `output_config.format`, a `tool_choice` of `{"type":"tool"}` or `{"type":"any"}`, and inside Message Batches.